The server certificate and the tunnel token are the MCP tunnel credentials that need rotation on Claude Platform, where MCP tunnels are in research preview. Rotate both on a regular schedule, and rotate them immediately if compromise is suspected. While stored, private keys and tunnel tokens should be covered by the organization's secrets-management practices.